The sysVI (System Variational Inference) architecture, as laid out in the scvi-tools skill of Anthropic's bio-research plugin, has an encoder, a latent variable and a decoder. Input counts enter the encoder, which is conditioned on system information such as technology, study or lab. The encoder produces latent z, labeled as biological. The decoder, also conditioned on system information, turns z into reconstructed counts.